Nadia is writing a new Python backend for a warehouse assistant on Claude Managed Agents. Stock checks against her inventory system are slow, and she wants the agent to carry on with other parts of an order while a check is in progress.

Async tools give her that: the agent can keep working and answer messages while its tool calls run. She turns them on in the Python SDK by passing the `async_tools` field when she creates the session:

```python
session = client.beta.sessions.create(
    agent=AGENT_ID,
    environment_id=ENVIRONMENT_ID,
    async_tools={"type": "enabled"},
)
```

`AGENT_ID` and `ENVIRONMENT_ID` hold the IDs of her agent and environment. The value is an object with `type` set to `"enabled"`. The field must be in the create call, since no later update can switch it on. She also needs the latest SDK version and a model that supports async tools.